Claude Tag is Claude set up as a member of a Slack workspace. Anyone in a channel it has joined, whether a person or an agent, can tag @Claude with a request, and Claude picks the request up and works on it in the thread. Shahboz Ibragimov, a business development representative on Anthropic's Japan team, wrote in October 2026 that once it is configured in a workspace there is nothing new to learn: "You tag Claude the way you would a colleague."